**A conversation about a deploy that is waiting for sign-off**

Two engineers are discussing an agent built on Claude Managed Agents (beta, header `managed-agents-2026-04-01`). It uses async tools, so it calls its tools from scripts.

**Priya:** The call that runs `./deploy.sh` needs my confirmation. I assumed the session freezes until I answer.

**Tomas:** Only that call is held. It won't start until you allow it, and code that needs its result waits along with it. The rest of the script's calls, the other scripts and the agent itself can carry on, though the server can delay a call.

**Priya:** I read `deploy.sh` an hour ago. Is that what I'm approving?

**Tomas:** You're approving the call's input. The file's contents aren't covered. Other calls could have edited it since then, or changed the shell's working directory or environment variables.

**Priya:** The migration call was requested first. If I approve only the deploy, does it queue behind the migration?

**Tomas:** Plan for any order. A call you allow can start while an earlier one is still waiting.

**Priya:** At least nothing ships if I stay silent.

**Tomas:** That isn't promised either. The agent can reach the waiting call's goal some other way before you answer.

**Priya:** What if I add a custom tool that messages me for permission?

**Tomas:** Asking a person through a custom tool doesn't stop the agent's other work. Put the control on the action. Set the `always_ask` permission policy on the tool that performs the deploy, or check the approval in your own code that performs it.

**Priya:** And if deploying is itself a custom tool?

**Tomas:** Then your client holds that call until you allow it.